Beta gating applies to the thread endpoints of Claude Managed Agents, such as `GET /v1/sessions/{sid}/threads/{tid}/stream`, which streams the events of one session thread. For a request that does not carry the managed-agents beta header, these endpoints do not exist. The result is a 404 on the stream URL. A missing header is one of the causes of that status; a wrong path or a wrong ID produces it too.